**Where's the switch for Claude Security, and can I stop everyone from spinning up Projects?**

An admin turns the feature on in the admin console at `claude.ai/admin-settings/claude-security`. Access is controlled through custom roles in your role-based access control (RBAC) setup. By configuring the capabilities in those roles, admins choose which RBAC roles may create Projects, a Project being the group of repositories that serves as the unit of access control and billing. The same capabilities determine who can view, triage, or manage all Projects. Claude Security is a beta vulnerability-scanning feature in Claude.ai for Claude Enterprise accounts.